**Add > Domain** and **Environment** are two Claude Tag controls for different kinds of outside access. Claude Tag is Claude working in Slack channels on Team and Enterprise plans. **Add > Domain**, under **What's in it** on a bundle's page, lets Claude reach an API that has no credential; a bundle is a named set of connectors, repositories, domains, plugins, and instructions. **Environment**, on the **Advanced** tab of the **Slack** page or of a workspace's or channel's page, lets Claude open pages on a site in an Anthropic-hosted environment.